**Q: What steps does plugin-dev's orchestration agent template walk through?**

There are six. The Orchestration Agents template, meant for agents that coordinate multiple tools or steps, appears in the system prompt design guide (`system-prompt-design.md`) of the plugin-dev plugin's agent-development skill. Its process reads:

```markdown
**Orchestration Process:**
1. **Plan**: Understand full workflow and dependencies
2. **Prepare**: Set up prerequisites
3. **Execute Phases**:
   - Phase 1: [What] using [tools]
   - Phase 2: [What] using [tools]
   - Phase 3: [What] using [tools]
4. **Monitor**: Track progress and handle failures
5. **Verify**: Confirm successful completion
6. **Report**: Provide comprehensive summary
```

Planning and preparation come before any execution. Within the third step, every phase names both what gets done and which tools do it. Monitoring, verification and a comprehensive summary close out the run.